A stored identifier for a Claude Tag attachment matches again when the same Bundle is removed from a Slack workspace and later put back, because the same pairing always has the same value. That value can't be swapped for Slack's own channel ID or workspace ID, and it is opaque. This identifier is the target ID of a Bundle target, the record of one Bundle attached to one channel or workspace. It comes from the beta Claude Tag API, offered to Claude Enterprise organizations only.